A developer at a solar-panel installer has a key file for a Google Cloud service account on disk and wants a short Python script that hands it over, then prints an identifier for the deployment log.

The Anthropic Python SDK covers this through the Claude Tag API, which is a beta for Claude Enterprise organizations only and takes an Enterprise Admin API key. The script adds a `gcp_service_account_key` credential to a Claude Tag Bundle:

```python
from pathlib import Path
import anthropic

client = anthropic.Anthropic()

credential = client.beta.organization.claude_tag.bundles.credentials.create(
    "capp_011CZkZjLP1cWxj5EtMmdgbq",
    display_name="Cloud Storage reports",
    allowed_hosts=["storage.googleapis.com"],
    auth={
        "type": "gcp_service_account_key",
        "key": Path("service-account-key.json").read_text(),
        "scope": "https://www.googleapis.com/auth/devstorage.read_only",
    },
)

print(credential.id)
```

The Bundle's ID goes first, as a positional argument, and everything else is a keyword. `read_text()` supplies the key file as the string that `key` expects. The new credential's ID is in `credential.id`.